# Comparing two candidate AWS accounts for an EFS bucket

A platform lead must choose a home for a new Amazon S3 bucket for customer-owned storage, which belongs to the Enterprise Frontier Safeguards (EFS) beta. The setup needs a bucket, a KMS key, and IAM roles, all created by one Terraform file in this case.

**Candidate A: the account that already holds a subsidiary's EFS bucket.** Sharing is allowed, even though the subsidiary is a different Anthropic organization. The new organization still needs a bucket and KMS key of its own, and the new bucket needs its own Terraform folder (or its own stack under CloudFormation). The cost is exposure. Engineers in that account who can create IAM roles, or who have wide Amazon S3 and AWS KMS permissions, could read Transcripts and Safety Case files, delete files, and cut off Anthropic's access.

**Candidate B: an empty account created with Sign up for AWS (new).** Anthropic recommends a dedicated account, but this sign-up path places it in an organization with AWS-managed policies. There, the `DenyAnyoneOutsideMyOrgAndAWS` statement of `ManagedAccountResourceControlPolicy`, a resource control policy (RCP), denies outside principals, so the step that exempts Anthropic's account applies. The lead should read AWS's "Managed policies for your organization" before attempting a change.

**If Candidate A has a similar RCP.** The team managing the organization's policies can say whether an RCP denies AWS STS actions to outsiders. That team often makes the edit, so the lead asks now, at the start.

For either account, **Test setup** in the Claude Console is the check: a blocking policy makes it fail at the IAM roles with several failed checks.